**Which tool choice values still work on Claude Sonnet 5.6? We use `any` so that the model has to call one of our tools.**

Only `auto` and `none`. Forced tool use, meaning a request that obliges the model to make a tool call, isn't available on Claude Sonnet 5.6. The two forcing values are `any` and `tool`, and a Messages API request that sends either one can return a 400 error.

Switching from `any` to `tool` therefore won't rescue your setup, because both break the same rule. Find every request that uses one of them, set its tool choice to `auto` or `none`, and adopt an alternative to forced tool use wherever your code depends on getting a tool call back from Claude Sonnet 5.6.